A new research assistant reads the safety pages of a draft protocol and cannot tell which clusters of capital letters name events and which name oversight bodies.

The abbreviation list at 10.3 of the clinical trial protocol template, in the clinical-trial-protocol skill of Anthropic's anthropics/healthcare repository, spells them out. Among the event terms, AE is Adverse Event, SAE is Serious Adverse Event, UP is Unanticipated Problem and DRE is Disease-Related Event. Among the monitoring terms, DSMB is Data Safety Monitoring Board, SMC is Safety Monitoring Committee and ISM is Independent Safety Monitor. For review and oversight, IRB is Institutional Review Board, EC is Ethics Committee and OHRP is Office for Human Research Protections.

These are the abbreviations used in the template. A finished protocol should carry a customized list, so its entries may differ.